**Q: After I rated a Claude Code session, a second question popped up about my transcript. What are my options, and can I make it stop asking?**

That second question, "Can Anthropic look at your session transcript to help us improve Claude Code?", is an optional step separate from the session rating. It offers three choices:

- **Yes** shares your session transcript data. It is uploaded to Anthropic, except on Amazon Bedrock, Google Cloud's Agent Platform, Microsoft Foundry, and signed-in Claude apps gateway sessions, where it is written to a local archive.
- **No** declines without sending anything.
- **Don't ask again** declines and stops the follow-up from appearing in future sessions.

Pick **Don't ask again** to be rid of it. Nothing is uploaded unless you explicitly select **Yes**.